**Q: When I read a Claude Tag Slack workspace, do I get its own settings or the values after our organization's defaults are applied?**

That depends on the `include_inherited` flag. Get Slack Workspace in Anthropic's beta API returns one workspace and its settings.

```
GET /v1/organizations/claude_tag/slack_workspaces/{id}
```

By default, `settings` holds what the workspace itself stores, and a setting that is null there is not set on the workspace and is inherited. Send `include_inherited=true` and `settings` holds what applies in the workspace once the organization's Slack defaults are taken into account. In that mode, the request fails with 503 rather than resolve against a settings level that could not be read.